**Brand new to Claude Code. What should I try it on first?**

Choose something real but contained. The ideal candidate is a bug or chore you have been putting off because it is tedious, not because it is difficult. That gives you a task from your own work with limited scope, so look through your postponed items before inventing an exercise or handing over your hardest open problem. This is the response that Anthropic's Claude Code champion kit suggests team advocates give to newcomers who ask where to begin, and it names the Common workflows documentation as the resource to read when you are ready for more.